Suppose an iOS 27 (beta) app is designed to work with files stored through the Claude API, or to hand Claude a large set of requests as one batch job. Neither design works over Apple's Foundation Models framework, whose provider protocol cannot represent them. The features in question, the Files API and batch processing, are both unavailable in Claude for Foundation Models, the beta Swift package for that framework. Direct Messages API access in another language comes from Anthropic's client SDKs.